A fitness app's workout-plan writer sends its requests to Claude through a cloud platform's own endpoint. The developer has been told to "go keyless" and has opened the Claude Console to register an identity provider. Before going further, she should check where the requests go.

The setup steps for Workload Identity Federation, Anthropic's exchange of an identity provider's JWT for a short-lived access token, are for workloads that call the Claude API directly. A workload that calls Claude through a cloud platform's own endpoint uses that platform's credentials instead. Claude Models on Google Cloud (Anthropic managed), for example, authenticates with Google Cloud credentials.

The endpoint decides the matter. Her workout-plan writer keeps using its platform's credentials. A second service that called the Claude API directly could federate, and Google Cloud is one of the identity providers it could use.